Runners using a trail-running club's chat mention trailheads and landmarks, while the club's weather service accepts only city names. A volunteer developer has been parsing each question by hand to work out what to look up. With tool use on the Claude Messages API, Claude supplies the arguments. When it calls a tool, the response contains a `tool_use` block whose `name` identifies the tool and whose `input` object holds the arguments for it.

In one exchange, `claude-opus-5-6` was offered a `get_weather` tool requiring a string `city` and was asked "What should I pack for Lands End today?" It produced this call:

```json
{
  "type": "tool_use",
  "id": "toolu_01T1x1fJ34qAmk2tNTrN7Up6",
  "name": "get_weather",
  "input": { "city": "San Francisco" }
}
```

The club's code reads `name` to pick the function, passes it `input`, and returns the output in a second request.